**Plan review: adding a second Docker Compose host to a Claude Enterprise MCP tunnel**

The proposal adds `host-b` beside the original `host-a`. The install uses the setup token certificate option. Its maintenance section makes three claims, and each needs a revision.

> "Both hosts renew the server certificate nightly."

Only the first host renews, on the daily schedule from setup. `host-b` is an added host, so it depends on someone copying each new certificate over from `host-a`. The plan should name who or what does that.

> "We check the expiry date on `host-a`."

The date has to be read on each host, and `host-b` is the one that shows whether the copy happened. Run this in the install's deployment directory on both machines:

```bash
sudo openssl x509 -in data/tls.crt -noout -enddate
```

> "Fresh certificates show that our certificate authority (CA) is fine."

They don't. The daily renewal doesn't check when the CA expires, so a new server certificate is no evidence about it. Add a separate task to read the CA's expiry date on the tunnel's page in claude.ai.

One item is missing altogether. The plan never confirms which kind of tunnel this is. Look at its page in claude.ai for a **Beta** badge or **Beta token**, and check whether a **Connect tokens** section exists. Either Beta marker, or the lack of that section, identifies a research preview tunnel. In that case, read the guidance on upgrading from research preview before relying on these expiry and renewal procedures.